Midway through a session, a grant-writing assistant for nonprofits switches off a tool it had added earlier, one whose `type` is a dated version requiring its own beta header. Thinking the tool is gone, the developer drops that header from the next request.

Under the Claude API beta `inline-tools-2026-09-15`, withdrawing a tool means appending a `role: "system"` message with a `tool_removal` block that points to the tool by reference. The removal does not erase anything: the message that defined the tool remains in the history and is sent with every later request. The same is true when a tool is replaced by a new definition.

So any beta header that a dated tool `type` in that old definition needs must go on every later request of the conversation. Derive the header list from all definitions in the history, not from the tools currently active.